**Briefing: Reported Results of Cox Automotive's Use of Claude**

**Subject.** Cox Automotive, which Anthropic's case study calls the world's largest provider of automotive services and technology, accesses Claude through Amazon Bedrock. It uses the models to produce tailored content inside its software solutions, so that dealers and consumers spend less time on marketing, vehicle merchandising and routine communications.

**Basis for the figures.** All numbers below are those reported in Anthropic's case study and describe the position at the time it was written.

**Result 1: leads and test drives.** Consumer lead responses and test drive appointments more than doubled through VinSolutions CRM, Cox Automotive's customer relationship management platform for dealers. The study's headline figure states this as a 2x increase.

**Result 2: seller feedback.** Among sellers using vehicle listing descriptions generated with Claude, feedback was 80% positive.

**Result 3: website content.** Cox Automotive's managed services platform cut the time needed to create dealer website content. Blog posts and landing pages became same-day deliverables, and SEO (search engine optimization) performance was maintained. More than 9,000 client deliverables had been generated when the case study was written.

**Reading the numbers.** Each figure measures a different thing for a different audience. The doubling concerns consumer lead responses and appointments, the 80% concerns sellers' feedback on generated listings, and the 9,000 is a cumulative count of content delivered to clients.